**Q: Can I get the answer text on screen sooner by changing how thinking is displayed in Claude API responses? I assumed hidden thinking meant no wait for it.**

That assumption doesn't hold. The measure you care about is time to first visible output: how long before the first output that a person or your application can use arrives, meaning the first text or the start of a tool call. When the model thinks first, that output comes only once the thinking is done, whatever the display setting.

This is why it can land many seconds later than time to first token, which is the moment the response starts and which counts a thinking token as the start. A display setting can even delay the first text, so measure before and after changing one.